Ski patrol managers review 1920x1080 webcam stills in a dashboard where Claude marks the lift queues. The developer currently sends full frames and corrects positions afterward in several places in the code.

A more reliable approach with the Claude API is to resize before sending. Compute the size Claude would process, which is the largest aspect-preserving size within the called model's edge and visual-token limits, and upload the frame at that size. Claude's coordinates then apply to the uploaded image as they are. On a standard-tier model (any model other than Claude 4.7 and later, limited to 1568 px and 1568 tokens), that size is 1456x819.

If the dashboard displays the 1456x819 copy, no conversion is needed. Marking the archived 1920x1080 original still takes scaling: clamp to the resized size, then multiply by original over resized, so x = 728 becomes 960.